**Q: If Claude writes most of the code at Headstart, what is left for the human engineer to do?**

Architecture and problem solving, according to Headstart co-founder Nicole Hedley. In Anthropic's case study on the AI-native software development company, she said: "Claude does 90 to 97% of the code implementation so I can focus my time on architecture design & problem solving." The 90 to 97% share is her figure for Headstart's client work, and she didn't attach it to a specific model version. The case study treats Claude's ability to generate nearly all of the required client code automatically as the core of how Headstart's development process changed.